LMS Integration is an option in the structured training program for Claude Enterprise, and it applies to organizations that use a learning management system (LMS). The organization packages its Claude training into trackable courses. Those courses serve two purposes: they let the organization monitor enablement coverage, and they let it tie course completion to access or to feature rollout milestones.